**Design note: discovery and enforcement with MCP roots**

A Model Context Protocol (MCP) server that uses roots, the local files and folders it has been granted access to, has two separate jobs to design. One lets Claude discover files, and the other keeps file operations within bounds.

**Discovery.** Claude must first be told what the roots are. A developer can expose them through tools or inject them straight into prompts. The tool route, applied to a video conversion request, runs as follows: Claude calls `list_roots` to see the accessible directories, uses `read_dir` on them to locate the file, and then passes the full path to the conversion tool. The user only has to name the file.

**Enforcement.** Telling Claude about the roots does not restrict the server's tools, because the MCP SDK has no automatic enforcement of root restrictions. The typical pattern is a single helper function that makes the access decision. In pseudocode:

```
is_path_allowed(requested_path):
    get the list of approved roots
    check whether requested_path falls within one of those roots
    return true or false
```

The input is the path a tool was asked to use, and the boolean result is the permission. Each tool that accesses files or directories calls the helper before doing its file operation.

**Resulting behavior.** With both parts built, a grant of Movies alone lets Claude find `biking.mp4` in `Movies/Sports` by name, while requests for Documents or Photos fail the check. This is how roots guard against accidental access to sensitive files outside approved areas, and the guard depends on the developer's implementation.